**Where do `BetaToolUseBlock` and `ToolUseBlock` get imported from? Same module?**

They come from two modules in the Anthropic Python SDK. The non-beta types `TextBlock` and `ToolUseBlock` are in `anthropic.types`. The beta types `BetaTextBlock`, `BetaToolUseBlock` and `BetaMessageParam` are in `anthropic.types.beta`.

```python
from anthropic.types import TextBlock, ToolUseBlock
from anthropic.types.beta import (
    BetaMessageParam as MessageParam,
)
from anthropic.types.beta import (
    BetaTextBlock,
    BetaToolUseBlock,
)

messages: list[MessageParam] = []
```

The Claude Cookbook's tool calling loop, which sends requests through `client.beta.messages.create`, imports both families and tests content blocks against both variants. It uses `isinstance(block, (BetaToolUseBlock, ToolUseBlock))` to find tool calls and `isinstance(block, (BetaTextBlock, TextBlock))` to find text. It also aliases `BetaMessageParam` to `MessageParam` for typing the conversation list.